**We're bringing up a second on-prem Kubernetes cluster, and its discovery document shows the same issuer as the first. Do I reuse the federation issuer I already registered with Anthropic?**

No, register a new one. In Workload Identity Federation (WIF), a federation issuer tells Anthropic how to validate a cluster's token signatures. With `inline` JWKS you paste in the cluster's signing keys, and Anthropic only compares `issuer_url` with the token's `iss` claim.

When several clusters share an issuer URL, each cluster's JWKS should be its own federation issuer. Run `kubectl get --raw /openid/v1/jwks` against the new cluster and create a second issuer from the contents of the returned `keys` array. Then bind every federation rule to its own cluster's issuer only, through that issuer's `fdis_...` ID in the rule's `issuer_id`.